Rosa runs a small translation bureau and built a tool that sends one prompt to Claude through the Claude API. It works for short jobs. Her larger jobs need several stages of work, and a single request no longer gets them done.

Two strategies exist for user tasks that Claude can't complete in a single request: workflows and agents. A workflow is a series of calls to Claude that follows predetermined steps. An agent gives Claude a goal and a set of tools and expects Claude to figure out how to reach the goal. Rosa picks between them by asking how well she understands the task. If she can picture the exact steps, she builds a workflow. If she isn't sure what task or task parameters Claude will receive, she builds an agent.